**Our Mac app calls Claude with App Attest. Last I heard, Claude Opus 5.6 and the Fable models were off limits for that setup. True?**

That information is out of date. On January 5, 2027, apps on macOS and iOS that use App Attest became able to call Claude Opus 5.6 and Claude Fable models. One condition comes with them: these models require 30-day data retention. If your app uses Claude Opus 5.6 or a Claude Fable model, check your App Store privacy details with that retention period in mind.